**Question: I'm an Owner and want our whole org on Deep for Claude Code Review. Will the reviews already running switch over too?**

No. A new review level applies only to reviews that start after the change, so a review that has already begun isn't affected.

To change the organization default, open **Organization settings > Claude Ship** on claude.ai, select Deep under **Review level**, and confirm with **Change level**. A Claude Ship admin can do this as well as an Owner.

Every repository uses the organization default unless it has been given its own level. A repository that someone set to Quick individually stays on Quick. Deep is the most thorough level, and it also takes the longest and costs the most.